A meal-kit company has two jobs waiting for a pair of Claude models. One is an agent that refactors the ordering app step by step, with dozens of easy edits between a handful of real design choices. The other checks ingredient lists in thousands of unrelated recipe files, far more text than one context window holds.

On Claude Platform, the shape of the work picks the strategy. The refactoring is serial and hard only in spots, which fits an advisor: a smaller model runs the loop and escalates those few choices to a frontier model. The recipe check fans out across genuinely independent files, which fits an orchestrator: a frontier model plans, dispatches pieces and synthesizes the results, especially when the work exceeds one context window. For either job, build the pairing only if it beats a single model's whole curve of score against spend.